**Q: There's an allowlist in the On-Call Kit where I can let Claude apply safe fixes itself, isn't there?**

There isn't. The read-only guarantee in the `ONCALL.md` policy of Anthropic's On-Call Kit says the agent never changes the state of any monitored system, that there is no allowlist and nothing to configure, and that "All mitigation is performed by humans."

The guarantee lists the agent's only outputs:

- messages in the channel;
- entries in the repo's log files `lessons.md`, `paging-log.md` and `eval/shadow-log.md`;
- updates to the bound weather report page (an optional status report), only if the team opted in;
- proposed diffs as PRs;
- pages, where a pager is bound.

The guarantee is written into the policy so that every reader knows the contract.